**Q: We support teams on the Zoom Video SDK UI Toolkit. What do they usually get stuck on, and how should we approach those tickets?**

Per the Video SDK forum-questions reference in the Zoom plugin (Anthropic's knowledge-work-plugins repository), UI Toolkit questions commonly fall into three groups: retrieving errors and logs from the UI Toolkit, capturing images or snapshots in the Toolkit, and detecting screen sharing when using it. The UI Toolkit is one of two UI styles the reference distinguishes, the other being Custom UI. Its answer pattern has two steps. First, confirm both the UI Toolkit version and the SDK version. Second, clarify which surfaces the Toolkit abstracts and which require the underlying SDK APIs.